# Clearance First Pass Versus Clearance Opinion

The `clearance` skill in `ip-legal`, the IP Counsel plugin in Anthropic's anthropics/claude-for-legal repository, separates its own work from a trademark clearance opinion. The table sets the two side by side as the skill describes them.

| | First pass (`clearance` skill) | Clearance opinion |
|---|---|---|
| Method | A knockout check for problems in the mark itself, plus a similar-marks check | A full professional search plus attorney judgment |
| Search coverage | Whatever is connected: Solve Intelligence, CourtListener, Descrybe or another available MCP connection | TESS, state registries, common law sources, international registries, domain and social, and trade dress and design marks where relevant |
| Likelihood of confusion | Raised as flags | Judged by an attorney, using factors a structured triage cannot fully assess |
| Result | A flag list that never concludes a mark is clear | An opinion resting on registered trademark counsel's judgment |

Search coverage in the first pass depends on the user's setup. When no research tool is connected, the skill tells Claude to state that in the output and carry on with the factor analysis only.

Because the two products are different, the skill requires the difference to be announced. Claude is instructed to place a disclaimer at the top of every output, and the instruction reads, "Do not drop it. Do not soften it." The disclaimer opens with "This is a first pass, not a clearance opinion." It closes with the sentence, "A registered trademark attorney evaluates before anyone adopts, files, or invests in this mark."